Replacing a Claude Console organization's IP allowlist could weaken its protections, and switching the Compliance API on or off changes how it is monitored. The Admin API therefore treats both as sensitive actions, requests that take an `org:admin` access token unless an admin has made the exception for API keys. The allowlist is replaced by `POST /v1/organizations/ip_allowlist`, and the Compliance API is switched by `POST /v1/organizations/compliance_settings`.